The maintainer of an aging inventory script for a chain of bike shops had a backlog: an intermittent miscount, a tangled 300-line function, no README and no tests. He assumed each chore would need its own custom integration with Claude.

One feature of Claude Platform suits all four: the text editor tool, which lets Claude view and modify files through commands that the maintainer's application runs. Its typical uses line up with his list. For debugging, Claude identifies and fixes bugs, from syntax errors to logic issues. For refactoring, it makes targeted edits that improve structure, readability and performance. For documentation, it adds docstrings, comments or README files. For testing, it writes unit tests based on its analysis of the implementation. He includes `str_replace_based_edit_tool` in a Messages API request and describes the chore in the user prompt.